A pooled group budget, the beta Claude Enterprise feature that gives a group one shared monthly amount, has two prerequisites. The group must already exist in Organization settings > Groups, and it must have a monthly spend limit, since the pooled budget sits on top of that limit. For a first group, a single team with a clear owner is a good choice.